**Progressive disclosure in Agent Skills**

Progressive disclosure is the three-tier loading strategy followed by every agent compatible with Agent Skills. Tier 1 is the catalog, made up of each skill's name and description. Tier 2 is the instructions, meaning the full `SKILL.md` body. Tier 3 is the resources: scripts, references and assets. The catalog loads at session start, the instructions when the skill is activated, and the resources when the instructions reference them.